**Prompt injection in agentic systems**

Anthropic's guide "Zero Trust for AI Agents" has a chapter on current threats to agentic systems that lists threat categories identified by OWASP. They include prompt injection, tool and resource hijacking, identity and access privilege abuses, memory and context poisoning, and supply chain risks. Prompt injection comes first on that list.

Prompt injection occurs when an external attacker inserts malicious instructions that cause an AI agent to follow the attacker's commands. The instructions arrive by one of two routes: directly, through user input, or indirectly, through external sources.

In direct prompt injection, the attacker crafts an input that overrides the system instructions. The techniques include explicit instruction overrides, encoding schemes like Base64 or hexadecimal that bypass filters, and adversarial suffixes, which appear meaningless to humans but influence what a model outputs. Research cited in the guide showed that algorithmic approaches can achieve 100% attack success rates with prompts that transfer across multiple model families.

Indirect prompt injection is the form that the guide calls more insidious. Here the attacker embeds malicious instructions in external data that an agent processes, such as a web page or an email. The user never sees the payload, and the agent executes it as if it were a legitimate request. The guide cites Microsoft Research as confirming that large language models (LLMs) cannot reliably distinguish informational context from actionable instructions.

After surveying these and the other threats, the chapter argues that chasing individual threats keeps defenders reactive and that Zero Trust principles provide a more durable foundation.